**`${CLAUDE_SESSION_ID}` in Claude Code skills**

`${CLAUDE_SESSION_ID}` is a substitution variable for Claude Code skill content, and it expands to the ID of the current session. It is useful for logging, for creating session-specific files, and for correlating skill output with sessions. This skill puts it in a log file name and passes along the typed arguments through `$ARGUMENTS`:

```yaml
---
name: session-logger
description: Log activity for this session
---

Log the following to logs/${CLAUDE_SESSION_ID}.log:

$ARGUMENTS
```